**Runbook: starting a supervised Claude Managed Agents session that uses MCP credentials**

Use this procedure when an on-call engineer starts a session (a running instance of an existing agent) and wants to watch it. The example uses the Python SDK.

**Before creating the session**

1. Collect the vault IDs, which start with `vlt_`. Vaults provide auto-refreshing MCP credentials as well as `environment_variable` secrets substituted at egress. List every vault now: `vault_ids` is set once, and an update request containing it is rejected.
2. Decide whether spending needs a ceiling. If so, `budget` goes in the create call, because it can be changed or removed afterward but never added. Write the amount in cents: `"500"` is $5.
3. Choose a `title` that will be recognizable in logs and dashboards, and put any key-value pairs of your own in `metadata`. Both are optional.
4. Find the workspace that owns the API key. For the organization's Default workspace use `default`; otherwise use the workspace's ID.

**Create it and print the link**

```python
session = client.beta.sessions.create(
    agent=AGENT_ID,
    environment_id=ENVIRONMENT_ID,
    vault_ids=[VAULT_ID],
    budget={"type": "limit", "max_list_cost": {"amount": "500", "currency": CURRENCY}},
    title="Ticket triage",
    metadata={"started_by": "on-call"},
)
print(f"https://platform.claude.com/workspaces/{WORKSPACE}/agents/sessions/{session.id}")
```

`WORKSPACE` has to come from a config value or the Console URL bar, since the response object does not report it.

**While it runs**

- Open the printed URL to follow the session in the Console rather than reading the event stream by hand.
- "Session not found" on a `default` link suggests that the session lives in another workspace. Correct `WORKSPACE`.
- A session that reaches its budget cap pauses in `idle` status, and the attached `stop_reason` gives more detail on why it stopped.